Token counting falls outside what Claude for Foundation Models can offer. This beta Swift package lets apps use Claude through the `LanguageModelSession` API of Apple's Foundation Models framework, and it surfaces a Messages API capability only when Apple's provider protocol can express it. That protocol has no representation for token counting, so the feature is not available through the package.